**The executor argument of `subscribe()` (Anthropic Java SDK)**

`subscribe()` on an asynchronous Claude API stream in the Anthropic Java SDK accepts a `java.util.concurrent.Executor` as its second argument. That stream's handler, the callback that receives each chunk, then runs on your executor instead of the client's default cached thread pool. The example builds a fixed pool of 4 threads, and it assumes an `AnthropicClient` named `client`, a `MessageCreateParams` named `params`, and JDK 25 for `IO.println`.

```java
import java.util.concurrent.Executor;
import java.util.concurrent.Executors;

Executor executor = Executors.newFixedThreadPool(4);
client.async().messages().createStreaming(params).subscribe(
    chunk -> IO.println(chunk), executor
);
```